"Let Claude approve when Code Review passes", a starter policy for the Claude Approvals check on GitHub pull requests, can start a billed Code Review at each push. Observe mode, in which the check only shows what the policy would decide, is billed as well. When the Code Review settings ask for fewer reviews than this, the policy adds to them.